# Questions and answers: the Zoom plugin's "Custom Meeting UI (Web)" guide

**Which skills handle a custom web UI around a real Zoom meeting?**
In the Zoom plugin, a partner-built plugin in Anthropic's knowledge-work-plugins repository, this work goes first to `meeting-sdk/web/component-view/SKILL.md`, the skill for Meeting SDK web Component View, which renders a meeting inside a page's layout. The OAuth skill, `oauth/SKILL.md`, supplies supporting auth guidance.

**Is the Video SDK ever the right route?**
Only if the user is building a non-meeting custom session product. Otherwise the guide says not to send this use case there, and it lists picking the Video SDK over Meeting SDK Component View as a common failure.

**What is the least that has to be built?**
The guide's minimal flow has five steps. A backend signature endpoint comes first. The browser then creates a single `ZoomMtgEmbedded` client instance and initializes it with a real DOM container. It joins using the signature that the backend generated together with the meeting credentials. Errors from join and init are handled explicitly in UI state.

**What else commonly goes wrong?**
Projects often lack backend signature generation, which is the first step of that flow. Meetings outside the app account can fail because OBF/ZAK requirements are missing. Apps that expect higher-end web meeting features can be missing SharedArrayBuffer headers. The guide also lists using the wrong password field name for the view.